**I assumed the group update call in the Claude Enterprise Admin API would let me swap out a group's roles. Is that right?**

No, that endpoint only renames. `POST /v1/organizations/rbac_groups/{rbac_group_id}` can change `name` and no other field, so a group's roles can't be edited through it. It requires an Enterprise Admin API key with the `write:rbac_groups` scope. Here is a rename with the Python SDK:

```python
client = anthropic.Anthropic()

group = client.beta.organization.rbac_groups.update(
    "rbac_group_01UvWxYzAbCdEfGhIjKlMn", name="Platform Engineering"
)

print(f"name: {group.name}")
```

This works for groups that your enterprise created directly (`source_type: "direct"`). Renaming a group provisioned by your identity provider (`source_type: "scim"`) returns 400, because the identity provider owns it.